Enrichr MCP Server, a Model Context Protocol (MCP) server listed as a plugin in the Claude marketplace, supports all available gene set libraries from Enrichr, according to its listing. It does not pass along every result of its gene set enrichment analysis. Only statistically significant results, defined as those with adjusted p < 0.05, are returned for LLM (large language model) tools to interpret.